**Q: Our collector gets prompts from Claude for Word just fine, but I can't find what Claude wrote back. Is the reply text in there somewhere, or am I missing a field?**

It depends on how the custom OpenTelemetry collector is delivered. The Claude for M365 add-in puts reply text on the `agent.stream` span (one per model API call of the main conversation) only when the collector comes from an administrator-managed settings document, such as the one Claude for Government delivers. In other setups, assistant response text is not included.

With a managed document, `response` holds the text blocks of Claude's reply, truncated per the attribute size cap, and `response_chars`, sent with it, gives the full reply length in characters. `response` is a content attribute, and the add-in includes only the content categories that the administrator selected.